Two weeks after paying the regular monthly bill, the office manager of a game studio sees another, smaller charge from Anthropic and suspects a billing error. The studio's founder had added three new hires to the company's Claude Team plan that morning.

That charge is a seat change invoice. On a Team plan purchased directly on the web, an owner who adds members or upgrades seats in the middle of a billing cycle triggers an invoice right away. Anthropic does not hold the cost until the next renewal invoice. The amount is prorated, meaning that it covers only the part of the cycle that was left when the seats were added or upgraded, which is why it comes to less than the full seat price. The office manager can record it as the cost of the three new seats for the rest of the current cycle.